Events that happen before a Claude Managed Agents session's event stream is opened are not delivered on that stream. If Go code calls `client.Beta.Sessions.Events.Send` and only afterward calls `client.Beta.Sessions.Events.StreamEvents`, whatever occurs in the gap never arrives over the server-sent events (SSE) connection. Swapping the two beta Go SDK calls closes the gap, because the stream is already listening when the user message is sent. That order, stream open and then message sent, is called the stream-first pattern.